**List organization users as the start of eDiscovery**

List organization users, `GET /v1/compliance/organizations/{org_uuid}/users`, supplies the first step of a typical eDiscovery flow on the Claude Compliance API:

1. List users for one or more organizations.
2. Filter that list against your own external records.
3. Feed the remaining `user_...` IDs into chat and project queries.

The endpoint requires a Compliance Access Key with the `read:compliance_user_data` scope.